# What "unset" means for five Claude Code settings

Many Claude Code keys have no default value in the usual sense. They are simply absent, and the product defines what absence does. Five notification and desktop keys show how the answer varies.

For two keys, absence defers to your account. `agentPushNotifEnabled`, the Boolean that lets Claude send push notifications to your phone, uses the value saved to your account when unset, or `false` if nothing is saved. A value that an older version left in `~/.claude.json` is still read. `disableArtifact`, the deprecated switch for the Artifact tool that publishes session output as a private claude.ai page, leaves the tool to follow your account's availability. Once a file sets it to `true`, the tool is off for all sessions that the file covers, and no other file can restore it.

For the other three, absence leaves a feature running:

- With `awaySummaryEnabled` unset, Claude Code shows a one-line recap when you return to the terminal after a few minutes. Non-interactive mode never shows it.
- With `disableDeepLinkRegistration` unset, Claude Code registers the `claude-cli://` protocol handler. The value that prevents this is the string `"disable"`.
- With `disableDesktopLocalSessions` unset, on-device Code sessions are available in the Claude desktop app.

The first four keys can go in user, project, local, or managed settings. The last is managed-only, needs Claude Desktop v1.37937.0 or later, and is ignored by the terminal CLI.

This user file sets three of them explicitly, though push notifications still need the mobile setup steps:

```json
{
  "agentPushNotifEnabled": true,
  "awaySummaryEnabled": false,
  "disableDeepLinkRegistration": "disable"
}
```